**Q: I've written a few importers, and the hard question is always what to do with malformed rows. How does the tinyshop example in claude-cookbooks want that handled?**

Rule 26 in the tinyshop sample's `RULES.md` requires that an import never stop on a bad row and never take part of one. The importer reports the line number and the reason, then carries on with the remaining rows. A row with too few or too many fields counts as bad.

Batch shipping in this made-up shop from Anthropic's claude-cookbooks repository follows a similar pattern. Under rule 17, shipping a batch never fails on an unknown order id, and it reports the id instead.